Dr. Sean Otto, Senior Director of Data Science and Analytics at AES, said in Anthropic's case study on the company's use of Claude: "The power of GenAI is in process improvement." He sees AI driving positive change in energy, a traditionally conservative industry. In his words, "AI is important because it's driving innovation and pushing people to question traditional ways of doing things. We're reimagining processes that have been unchanged for decades."